# True or false: six claims about async tools sessions

Each claim concerns a Claude Managed Agents session (beta, header `managed-agents-2026-04-01`) created with async tools, in which the agent calls tools from short scripts and keeps working while the calls run.

**1. Time that the agent spends merely waiting is free.**
False in general. Runtime accrues whenever the session is `running`, and waiting for a script or for a server-run call counts. The exception is a call waiting on your client: it accrues nothing once nothing else runs and the session is idle.

**2. A session budget is a ceiling that the list cost can't cross.**
False. Checks happen before each model request and when a script makes a call, but open work can continue at the cap and carry the list cost past the budget.

**3. Turning on async tools adds input tokens to every model request.**
True. The server supplies a tool for starting scripts and a tool for waiting, and both definitions are counted in each request. Script output can also prompt a new model request each time it appears.

**4. A webhook will reveal every call that needs an answer.**
False. One might never come for a call, so keep a stream open or include `running` sessions when you list events.

**5. Every `user.custom_tool_result` on the stream came from your client.**
False. The server writes the same event when it closes a call, and a script is able to send it too.

**6. A `bash` call awaiting confirmation can find a different shell state when it's approved.**
True. The pending approval doesn't stop the agent's other work, and the shell's state can change during the wait.